Two sister teams run the same warehouse-picking agent on Claude Fable 5.1. It adds entries to `tools` mid-task and resends the earlier thinking blocks, which hold the model's reasoning. The veteran team's copy runs, while the new team, which first used Claude on Amazon Bedrock in September 2026, gets 400 errors.

Account age explains it. On Claude Fable 5.1, the API checks that nothing before a thinking block has changed. Starting September 1, 2026, replaying a block after changing `system`, `tools`, or an earlier message returned a 400 error for accounts that are new on or after August 31, 2026. On Amazon Bedrock and Claude Models on Google Cloud (Google managed), that date is judged by first use of any Claude model there.

The new team avoids the error by leaving `system`, `tools`, and earlier messages unedited once a thinking block follows them.